**Why Claude can draw on another conversation in Claude Desktop on 3P**

A user might see Claude pull up something from a different chat or task with no permission request beforehand. In Chat in Claude Desktop on third-party (3P), that is expected from version 19.56994.0 onward, where the user's other chats and tasks stored on the device are searchable and readable by Claude. The behavior is known as access between chats and tasks, and there is a way to switch it off.